# Troubleshooting Claude Code mods: matching a message to its limit

A mod is a Claude Code plugin whose hooks call the mods API, the methods under `$`. Several limits report themselves with fixed text.

**`is over the 4194304-byte limit`**
A `$.http.fetch` call rejected because the response's `Content-Length` header declared more than 4 MiB. Without such a declaration, an oversized body behaves differently: `text` holds the first 4 MiB and the remainder isn't read. The call disregards the header when its last request after any redirects uses `HEAD` (v2.1.296 or later) and on 204, 205, or 304 responses (v2.1.299 or later).

**`did not answer within <n>ms`**
Your mod called a method that another mod added in its `engine.create` hook, and the call timed out. The number `<n>` is the limit, which is at least 10 seconds. The timeout doesn't cover async generator methods.

**`nesting deeper than 28000 levels is not supported`**
On v2.1.299 or later, one of three values went past 28,000 levels:

- The arguments of a mods API call. The call rejects.
- A changed event passed to `next`, outside `ui.render` and async generator hooks such as one on `turn.step`. Here `next` rejects.
- A hook's return value, outside `ui.render`, `ui.resolve`, and async generator hooks. The result is refused, and the notice that reports it includes this text.

**`a plugin holds at most 500 placed rows`**
The mod already has 500 rows from `$.ui.place` in the conversation. This case isn't a rejection. A call with a new `id` resolves to the following value, so check `isPlaced`:

```js
{ isPlaced: false, reason: 'a plugin holds at most 500 placed rows' }
```